Kenji's team built the endpoint that inspects their company's Claude traffic. Over the weekend it began behaving differently, and he has been messaging every administrator to ask whether anyone touched the setup or replaced the secret.

The Claude Compliance API's activity feed keeps a record of changes to the organization's Inference hooks configuration, so he can query it instead. Three activity types matter:

- `inference_hooks_config_updated`: the configuration was created or updated. A first-time setup and a later edit share this type.
- `inference_hooks_config_deleted`: the configuration was removed.
- `inference_hooks_signing_secret_generated`: a request signing secret was generated for the configuration.

```http
GET /v1/compliance/activities?activity_types[]=inference_hooks_config_updated&activity_types[]=inference_hooks_config_deleted&activity_types[]=inference_hooks_signing_secret_generated
```

Results are paginated, and Kenji continues requesting pages until `has_more` is `false`.